A data engineer uses Claude Code with a helper that reads through hundreds of pipeline files. She wants that one helper's context automatically compacted at a smaller size, without touching the main conversation. The helper is a custom subagent, which runs in its own context window, and the `autoCompactWindow` frontmatter field lowers the auto-compact window for that subagent alone.

```yaml
---
name: pipeline-reader
description: Reads pipeline definitions and summarizes dependencies
autoCompactWindow: 100000
---
```

The value is a token count, and it must be `100000` or more, so her example uses the lowest allowed setting. The field serves to lower the window. It requires Claude Code v2.1.296 or later, so she checks her version before relying on it. Like other multi-word frontmatter fields, it is written in camelCase and must be spelled exactly.